**I'm new to this and regex scares me a bit. Can I just tell Hookify in plain English what I want it to catch?**

You can. The Hookify plugin for Claude creates rules from natural language: type the `/hookify` command and follow it with your instruction. These two examples come from the plugin's marketplace listing:

```
/hookify Warn me when I use rm -rf commands
```

```
/hookify Don't use console.log in TypeScript files
```

The first asks for a warning about a dangerous bash command, and the second targets `console.log` calls in TypeScript files. Hookify rules themselves are markdown files configured with YAML frontmatter, and they support regex pattern matching, but the starting point here is an ordinary sentence passed to /hookify.